A grant-writing tool asks Claude Sonnet 5, at `high` effort, to research past awards with tools and then draft a long proposal. Some responses are nearly all reasoning, and the draft breaks off after a few sentences with this value:

```text
stop_reason: "max_tokens"
```

The output budget is too tight. `max_tokens` is a hard limit covering thinking and response text, and on long tasks adaptive thinking (on by default on Claude Sonnet 5) can consume a large share of it. At `high`, `xhigh` or `max` effort, Claude Sonnet 5 needs headroom in `max_tokens` for thinking and tool calls.

Either of two changes resolves the truncation. The developer can raise `max_tokens`, or drop the effort parameter to `medium`, which reduces token usage while trading off some intelligence.